"Ground floor only, please," a renter types while an apartment-search agent is still fetching listings. The harness forwards the remark as a system message right after the listings come back, and the agent carries on showing fourth-floor flats.

On Claude Sonnet 5.5 and Claude Haiku 5.5 this can happen because both models are trained to resist prompt injection through tool results. A system message placed immediately after a tool result may be treated as untrusted text and ignored.

The renter's words belong in a `text` block after the last `tool_result`, inside the same `user` message. If the harness has a notice of its own, such as a reminder, that goes in a separate mid-conversation system message (`role: "system"`) after that `user` message. A notice and the user's words never share a block.